# How to start the breakdown chain in Claude for Manufacturing

The `breakdown-to-next-report` skill in Anthropic's Claude for Manufacturing plugin diagnoses a stopped machine and carries the result into the next production report. Starting it takes a request and whatever evidence is at hand.

**Ask for it.** The skill is meant to be used when someone says "run the breakdown chain," "a machine went down," "diagnose this and get it into the report," or "breakdown to next report."

**Describe the event.** The breakdown event is either a user's report or a maintenance work order. It can arrive in conversation, through a connector to a CMMS (computerized maintenance management system), or in a maintenance export. The skill captures the asset, the time it went down, the symptom and the fault codes.

**Add sensor data and photos if they exist.** The sensor window around the failure comes as a CSV from a historian export, scheduled or on demand; a historian is the system that stores plant sensor readings. Technician photos are uploaded or come from M365. Anything else is whatever the two member skills, `breakdown-diagnosis` and `daily-production-report`, read.

**Do not wait for a connector.** None is required, and the chain runs with no sensor data at all. When a CMMS connector is present, the skill reads assets, history and PM (preventive maintenance) plans from it. Limble is the worked example.

**Keep the close-out notes in the maintenance history.** The skill tells Claude to read the sensor window, the maintenance history with its free-text close-out notes, the photographs and the manufacturer's manual together. It rates the close-out notes as the highest-signal input and the least used, since they hold what technicians actually wrote about what they found, in prose that nobody aggregates.